**List and endpoint keys in the Locked down profile**

Besides its on/off keys, the Locked down security profile for Claude Desktop on third-party (3P), an example set of configuration keys, contains these four:

| Key | Value |
| - | - |
| `disabledBuiltinTools` | `["WebSearch","WebFetch"]` |
| `allowedEgressHosts` | `[]` |
| `allowedWorkspaceFolders` | `[{"path":"~/Documents/Claude"},{"path":"~/Claude/Projects"}]` |
| `otlpEndpoint` | `<your-collector>` |

The placeholder `<your-collector>` stands for the organization's own OTLP collector. On a Claude apps gateway, and on versions before Claude Desktop 19.28495.0, the empty list goes under `coworkEgressAllowedHosts`, the earlier name of `allowedEgressHosts`.